**Default effort on Claude Sonnet 5.6**

The effort level on Claude Sonnet 5.6 defaults to `medium`. Claude Sonnet 5.5 uses `high` as its default, so a Claude API request that never set effort runs at a different level after the move, and the API returns no error about it. Code that needs to remain at `high` has to set that level explicitly. The level names also don't map to identical amounts of thinking on the two models, so try several levels on your own tasks before choosing one for Claude Sonnet 5.6.